**One failure path for bad input and unknown tools in a Claude agent**

An oversized attendee list and an unrecognized tool name are different faults, yet a hand-written Python agent for the Claude API can report them identically. The first is raised with `raise ValueError("Too many attendees (max 10)")` and the second with `raise ValueError(f"Unknown tool: {name}")`. The loop's `except` branch converts whichever one occurs into an error result for the `tool_use` block, named `block` here:

```python
try:
    result = run_tool(block.name, block.input)
    tool_results.append(
        {"type": "tool_result", "tool_use_id": block.id, "content": json.dumps(result)}
    )
except Exception as exc:
    tool_results.append(
        {"type": "tool_result", "tool_use_id": block.id, "content": str(exc), "is_error": True}
    )
```

Both `raise` statements belong in the application's dispatcher function, `run_tool(name, tool_input)`.